**How long should I back off after a Claude API 429?**

Check the response for a `retry-after` header. When it is present, its value is the number of seconds to wait before you send the request again.

Also consider why the 429 happened. Besides the per-minute request and token limits, the Claude API has ramp limits, which cap how fast your organization's token usage on a model can grow, so a sharp jump in usage can trigger a 429 as well. Each model has its own ramp limit. Heavy usage on one model does not prepare another model for the same load, so when you move a large workload between models, shift it over gradually.